**Whole cents on display, full precision in enforcement**

When Claude Managed Agents (beta) decides whether a session has hit its spend cap, it compares the budget with an unrounded total priced at public list rates. What a client sees is coarser, because the session and its events round that total to the nearest whole cent. Code that compares the displayed number with the cap should allow for a difference of up to half a cent in either direction. The rounded figure appears in the `list_cost` field.